A hobbyist runs Alpine Linux on a home server and wants Claude Code there to help tidy his backup scripts. After installing, `claude` fails with `Error loading shared library ld-linux-x86-64.so.2: No such file or directory`. He runs `ldd --version 2>&1 | head -1`, and the output mentions `musl`, so his system's C library is musl and the Claude Code binary he received is the glibc variant.

The repair for a musl system holding the glibc binary goes in this order:

1. Remove the existing Claude Code installation.
2. On Alpine Linux, install the packages named in Claude Code's Alpine Linux setup instructions. This has to happen before reinstalling.
3. Run the Claude Code install command, which installs the musl binary.

Step 2 is specific to Alpine Linux. On another musl system, he would remove the installation and then run the install command.